The Sprites MCP server has a family of tools prefixed with `service_`, six in total. They are part of the Sprites plugin in the Claude marketplace, which lets Claude manage sprites, defined by the listing as persistent Linux computers that provide hardware-isolated execution for arbitrary code.

```
service_create
service_get
service_list
service_logs
service_start
service_stop
```